At a craft brewery, a developer wants Claude to write and run small analysis scripts over fermentation readings. The company's logins, permissions and invoices all live in AWS, so the developer assumes that Anthropic's own tooling is out of reach and starts sketching a home-made script runner.

Claude Platform on AWS is worth checking first. It makes the full Anthropic platform reachable through an AWS account: the Messages API, Agent Skills, code execution and beta features, subject to some feature limitations.

The arrangement is a commercial integration for billing and access. AWS supplies three pieces: authentication (SigV4, which is AWS request signing, or an API key), access control through IAM, and billing through AWS Marketplace. The Claude models themselves run on Anthropic-managed infrastructure. The brewery keeps its AWS sign-in, permissions and billing, and can use the platform's code execution for the fermentation analysis.